**Registration endpoint (optional)** is optional only in the sense that one type of OAuth client doesn't use it. The field is part of **Tunnel OAuth configuration**, the setting that gives a Claude Enterprise MCP tunnel connector its OAuth URLs. With dynamic client registration, the field is required and takes the same kind of URL as **Token endpoint**, for example `https://auth.abc123.tunnel.anthropic.com/oauth/register`. With your own OAuth client, meaning one that you registered with the authorization server yourself, the field has to stay blank.